"Tell me about this company" got Arjun a tidy profile that could have been written five years ago. He sells commercial insurance, and nothing in the profile gave him a reason to call this month.

Two changes to his Claude Cowork prompt address that. First, he lists the sections he wants: what they do, what's changed, where we fit, three openers. That gives Claude the page structure up front, so the account brief reads like his own instead of a generic company profile. Second, he sets a time window. A phrase such as "in the last quarter" pushes the research toward recent filings, hires and news, so the openers tie to a live trigger rather than evergreen facts. Together, the two changes read:

```
Cover what they do, what's changed in the last quarter, where we fit, and three openers for the first call.
```